**Estimating the size of a migration**

A migration that adds 40 values to a tag key's list and then tags 300 projects makes 340 requests for those steps. No single request covers several projects or adds several values in the beta project tag endpoints of the Claude Admin API. Each of the 340 calls uses up part of the organization's Admin API rate limit, so that limit belongs in the estimate before the job starts.